A cloud administrator at a university is clearing out unused resources. One Cloud Storage bucket used to serve a region for Claude on Google Cloud's Agent Platform, but the region no longer uses it. He wants to delete it and remove the access that Anthropic was given.

He has to check a date first. In the beta Claude API's Google-managed data controls, a `BetaGoogleManagedRetiredBucket` is a bucket that a region has retired, and it comes with an `expires_at` time. Until `expires_at`, the customer must keep the bucket, and Anthropic's access to it, as they were when the bucket passed verification.

That rules out both halves of his plan for now. The bucket has to stay, and Anthropic's access has to match its state at verification, so he leaves both alone until `expires_at` arrives.